**Is anything in the EFS Terraform ours to tune, or is it all hands-off?**

One setting is yours: `review_expiry_days`, the lifetime of review files in an Enterprise Frontier Safeguards (EFS) Amazon S3 bucket. It takes 1 to 9999 and defaults to 2555, roughly 7 years. Set it by adding this to the apply:

```bash
-var "review_expiry_days=<days>"
```

Pick a number at least 8 days beyond the time to respond to a case, which you get by asking Anthropic. Any object whose name starts with `review-` expires, even mid-review. A new value also hits existing files, so lowering it can expire older files and remove earlier versions.

Otherwise, don't edit the bucket configuration, bucket policy, key policy, roles or role policies.